`git.max_concurrent_transfers` and `git.max_push_bytes` are two Git limits on a self-hosted Claude Managed Agents server. The first sets the most Git requests that one server carries at once, with a default of `32` and a minimum of `1`. The second sets the most bytes that one push can send, with a default of `2147483648` (2 GiB) and a minimum of `1048576`.